**Seeing how much a school or district uses Claude**

School IT staff who want to follow their organization's use of Claude have a built-in way to do so. When a US K-12 school or district runs Claude for Teachers as an organization for its educators, the admins can track usage as part of the Enterprise admin controls they receive. The place to look is Organization settings, where all of those controls are gathered.